**Picking up, branching and rewinding in the TypeScript Agent SDK**

Three session needs map to three `query()` switches in the TypeScript Agent SDK, all off by default. To carry on with the latest conversation, set `continue` to `true`. To resume a session but branch under a fresh session ID, leaving the original uncontinued, pair `resume` with `forkSession: true`. To track file changes so that they can be rewound, turn on `enableFileCheckpointing`.